Before deleting an old preinstalled version of the remote server or Claude Code from a Linux host used for Claude Desktop SSH remote sessions, an administrator needs to know whether any process is still running from those files. If one is, or if some device hasn't updated yet, the old version stays. To see which processes run from the preinstall folder, sign in to the host and run this as root:

```bash
ls -l /proc/[0-9]*/exe 2>/dev/null | grep /usr/libexec/claude-desktop-ssh/
```